**What happens when `feedbackSurveyRate` is unset**

`feedbackSurveyRate`, the probability that Claude Code shows its session quality survey in an eligible session, is unset by default. Claude Code then uses the rate that Anthropic sets remotely. Amazon Bedrock, Google Cloud's Agent Platform and Microsoft Foundry don't receive remote configuration, so there the built-in rate of `0.005` applies. A per-session override exists as well: the environment variable `CLAUDE_CODE_DISABLE_FEEDBACK_SURVEY` set to `1` turns the survey off for one session, whatever rate the key holds.